Priya leads a small support team and wants Claude to help with her company's Zoom account, but she can't tell whether to let Claude call tools directly or have an engineer write ordinary API code. The partner-built Zoom plugin in the anthropics/knowledge-work-plugins GitHub repository has a skill for this question, called design-mcp-workflow. Its stated job is to design a Zoom MCP workflow for Claude, meaning a setup in which Claude works with Zoom through MCP tool calls. The skill is meant for three occasions: deciding whether Zoom MCP fits a task, planning tool-based AI workflows, and separating MCP responsibilities from REST API responsibilities. Priya's question matches the first and third, since she needs to know whether tool calls suit the job and which parts belong in API code.